A task's `inputRequests` keys, which identify the server's requests for client input, have to be unique only within the lifetime of that task. SEP-2663, the Model Context Protocol (MCP) Tasks Extension proposal created 2026-04-27, does not extend that scope to keys from a preceding multi round-trip request (MRTR) phase. Although the two flows share field names, clients do not need to deduplicate keys across them. The SEP is Final and preserved as a historical record; authoritative requirements live in the current specification.